**I'm taking screenshots of the approval page for our onboarding guide while our Linked billing app is still in testing. Will customers see the same screen after launch?**

Not quite, so retake them once the app is live. Two parts of the approval page, where a customer links their organization and sets a monthly spend limit, change with the app's status.

While the app is in testing, in review, or not approved, the amount field is prefilled with $50 USD, and the **Continue without a limit** option isn't offered. On a live app, the amount field starts empty and **Continue without a limit** appears. Linked billing belongs to Claude Platform OAuth, which is in beta, so its behavior can also change during the beta.